Slightly outdated context files are acceptable, one startup CEO said, provided the agent can quickly verify and course correct. His company starts Claude Code sessions fast by supplying known details: where the database and data warehouse are located, some schema information and overall company context. Those details live in a shared GitHub repo of Claude Code skills, meaning reusable instruction files. The company is Emergent, and co-founder Mukund Jha described the setup in the August 20, 2026 article "The Claude Code guide for startups."